**I run an HR team and we're buried in employee questions. Did Fountain's AI assistant cut down support requests for anyone?**

One customer reported that it did. In Anthropic's case study on Fountain, a frontline workforce management platform whose AI features run on Claude, a Fountain customer said its HR support tickets dropped 30% after it enabled the AI assistant. The number is that customer's own report, and the customer is not named. Resolving support issues was among the tasks that Fountain set out to automate with Claude.